**Responding to members' connector requests as a Team plan Owner**

When a member of a Claude Team plan asks for a connector (an MCP server from the Connectors Directory), an Owner has two choices: dismiss the request, or enable the connector for the organization. Both actions are available in two places within **Organization settings**. One is under **Notifications**, in the **Requests** tab. The other is the **Connectors** page, where a section named **Requested by your team** sits above the connector list.